**After `is_error: true`: three ways the conversation can continue**

`is_error: true` on a `tool_result` block in the Claude API delivers two things to the model: the failure flag and the error text in `content`. Claude, for example `claude-opus-5-6` in a calendar agent, reads that text and responds accordingly. It can call the tool again with corrected input, ask the user for clarification, or explain the limitation that blocked the request. A retry comes back as a new `tool_use` block, which is Claude's request to run a tool, and the application's loop executes it like any other call.